**In Kubernetes, how do two containers share the SWA token for Claude without it landing on the node's disk?**

Use a memory-backed `emptyDir` volume (`medium: Memory`) and mount it at `/run/swa-agent/anthropic` in both containers: the spiffe-helper sidecar and your application.

In the Idira Secure Workload Access (SWA) setup for the Claude API, the sidecar runs `spiffe-helper -config helper.conf` as the same user as your workload. Mount `helper.conf` in the sidecar's working directory, for example from a ConfigMap. With `cert_dir` in that config set to `/run/swa-agent/anthropic`, spiffe-helper writes the JWT-SVID (the short-lived SWA token) into the shared volume, where the Anthropic SDK in the application container reads it.

Keep the file readable only by your workload, since any reader can call the Claude API as it.